**The morning-note Skill in Claude for Financial Services**

Anthropic's GitHub repository anthropics/financial-services holds reference agents, skills and data connectors for financial-services workflows. One of its skills, morning-note, belongs to the earnings-reviewer agent plugin and sits at `plugins/agent-plugins/earnings-reviewer/skills/morning-note/SKILL.md`. It instructs Claude to draft concise morning meeting notes that summarize overnight developments, trade ideas and key events for coverage stocks, meaning the companies an analyst follows. The design target is the 7am morning meeting format, which the skill describes as "tight, opinionated, actionable."

Six phrases trigger the skill: "morning note", "morning meeting", "what happened overnight", "trade idea", "morning call prep" and "daily note".

The work proceeds in four steps:

1. Overnight Developments
2. Morning Note Format
3. Quick Takes on Earnings
4. Output

Step 2 supplies a template meant to be readable in 2 minutes. A header gives the date, the analyst's name and the sector coverage. Four sections follow: Top Call, Overnight/Pre-Market Developments, Key Events Today, and Trade Ideas, the last of which appears only if there are ideas to offer.

Step 4 sets the delivery format. The note comes out as Markdown text for email or Slack, or as a Word document if formal distribution is needed. Its length is capped at 1 page, because the skill holds that portfolio managers (PMs) and traders won't read more.

The repository states that none of its contents is investment advice. Its agents draft analyst work product for review by a qualified professional, and every output is staged for human sign-off.